**Q: Trying to cut spend on the Claude API. `low` or `medium` effort, how do I choose?**

Match the level to how demanding the task is. Effort sets how many tokens Claude spends, and these two levels save different amounts:

- `low` is the most efficient. It delivers significant token savings with some reduction in capability, which fits simpler tasks that need the best speed and lowest cost. Subagents are a typical example.
- `medium` is the balanced option. Savings are moderate, and it fits agentic tasks that have to weigh speed, cost and performance together.

So a helper doing one simple step is a candidate for `low`, while an agent that must stay capable points to `medium`. This is a general guide, and the recommended levels for your particular model win where they differ.